**Questions and answers: can I use Claude's own browser in Cowork?**

*Does Claude need my Chrome browser for the web part of a Cowork task?*
It does not have to borrow it. In the changelog entry "Claude gets its own browser in Cowork," Anthropic announced a browser built into Cowork, which lets Claude check pages, fill forms and handle a task's web steps in a browser of its own.

*I am on Pro, Max, Ultra or Team. Is my plan included?*
Yes. Those were the four plans that the built-in browser was rolling out to at the time of the announcement.

*What if my organization is on Enterprise?*
Access then depends on an admin. Enterprise admins are the ones who turn the browser on for their organization.

*Which app has the feature?*
The Claude desktop app contains the built-in browser.

*Can I decide which browser Claude uses?*
The choice is yours, and the control sits under Settings > Cowork in the desktop app.

*Will I have to sign in to a site again in each new session?*
According to Anthropic, you log in once, because sign-ins in the built-in browser are shared across Cowork sessions.